Picture a word-guessing game whose system prompt holds the secret word and says never to reveal it. When the Claude Messages API summarizes that conversation through beta threshold compaction (`compact_20260112`, header `compact-2026-01-12`) on Claude Sonnet 5.6 or Claude Opus 5.6, the model is told to omit the word, to retain the rule against revealing it, and that anything the player shared may be included. System messages get the same treatment as the system prompt. The word might still appear in the summary, so players should never see it displayed. These directions come from the default compaction prompt on those two models.